**One of our teams built some great Claude Code skills and hooks. How do we get them to everybody else in the company?**

Use plugins and private marketplaces. Together they are the way Claude Code skills and hooks get distributed organization-wide, so they fit your case of spreading one team's work to the whole company. The Claude Academy AI-native SDLC playbook reflects this relationship in its suggested sequence for platform teams: hooks come first, then skills, and then plugins and private marketplaces, which carry the previous two out across the organization. That sequence is a rough rollout order, and managed MCP is the control listed next.